"Claude is exceptionally good at agentic work" is the explanation that Anthropic's Claude Agent SDK cookbook README gives for a product's true breakthrough. The README treats this as more fundamental than state-of-the-art coding, which it says is not the only reason for the product's standing. The product in question, which the README counts among Anthropic's most successful, is Claude Code.